Two kinds of skill reference appear on the agent version in the example response of the Claude API's beta Managed Agents endpoint List Agent Versions. The one with `skill_id` `"xlsx"` has `type` `"anthropic"`, and the one with a `skill_...` ID has `type` `"custom"`. Their `version` values, `"1"` and `"2"`, are strings, unlike the agent's own integer `version`. These three-field entries form the `skills` array.